**Hiding credential locations from sandboxed Claude Code commands**

Administrators who want credential locations hidden in every session should not rely on the Claude Code sandbox's credential preset alone. Certain Claude Desktop sessions ignore the preset, and those need managed `deny` entries for each location to hide. A developer can also reopen a location that is hidden by default, such as through `filesystem.allowRead`. What managed settings can do, on Claude Code v2.1.341 or later, is stop developers from changing the preset itself, by setting `sandbox.credentials.preset` to `"standard"`:

```json
{
  "sandbox": {
    "credentials": {
      "preset": "standard",
      "files": [{ "path": "~/.aws/credentials", "mode": "deny" }]
    }
  }
}
```